A librarian who codes on the side has a function that checks whether a book is on the shelf. He needs to tell Claude that it exists and what arguments it expects.

In the Claude API, he adds a client tool definition, for a tool that his own code runs, to the `tools` array. It includes `name`, the tool's name; `description`, which is optional but strongly recommended; and `input_schema`, a JSON schema for the tool's `input`:

```json
[
  {
    "name": "check_availability",
    "description": "Check whether a book is on the shelf, given its ISBN.",
    "input_schema": {
      "type": "object",
      "properties": {
        "isbn": {"type": "string", "description": "The book's ISBN"}
      },
      "required": ["isbn"]
    }
  }
]
```

The schema describes the `input` shape that the model produces in `tool_use` output content blocks, here an object with an `isbn` string that his function can take directly.